A user who manages several clients needs to know which ad accounts require attention first. The Whatagraph Marketing plugin for Claude provides this as a single table, with those accounts placed at the top, after sweeping every client and ad account in Whatagraph in one pass. The health sweep is read-only, and the plugin's Claude marketplace listing names it portfolio-check.